An on-call engineer named Dele is paged because a teardown job failed with `404` while removing a callback registration from the company's Claude organization. His first reading is that the registration was already gone, and he nearly marks the job as harmless.

That conclusion is not safe. The job calls the Claude API's Delete Organization Webhook Endpoint method, `DELETE /v1/organizations/webhooks/{webhook_endpoint_id}`, which is in beta, and a `404` from it can have causes unrelated to the particular endpoint. One is that the request lacks the header `anthropic-beta: webhooks-2026-10-07`; the API then responds exactly as if it did not exist. Another is that Anthropic has not yet turned organization webhook endpoints on for the organization, something it does one organization at a time.

Dele inspects the headers the job sends first, then considers whether the feature is on for his organization.